**Help desk answers: the "older servers" banner in Claude Desktop**

These answers cover Claude for Government and Claude Desktop on third-party (3P).

*A user reports a message saying "Claude may stop connecting to some older servers." Has something failed?*

No. The message is an early warning of a security change, and nothing is broken. It shows up whether or not any of the organization's servers is affected, so its presence says nothing about the state of those servers.

*Another user describes a window called "Some servers may need an update." Is that a second problem?*

It is the same notice. Its **Details** window is titled either **Some servers may need an update** or **An upcoming change for some servers**.

*How does a user get rid of it?*

Click **Done** first if the **Details** window is showing. After that, click the **X** on the notice at the top of the app.

*The user closed it and it reappeared. Why?*

The notice is able to return, and an app update is one occasion when it can.

*Can an administrator hide it in Claude for Government?*

The admin portal offers no setting for that. The notice disappears without any action within 24 hours of appearing.

*Can an administrator hide it on 3P?*

Yes, for most of the warning period. Set `disableConfigDeprecationWarnings` to `true` in the configuration source that the devices use. The setting hides this notice together with the app's other deprecation warnings, but only until their last 24 hours.